**How do I write an entry in an agent's list of agents it can delegate to, in Terraform? And can it call itself?**

With the Anthropic Terraform provider, an `anthropic_beta_agent` has two such lists inside the `multiagent_20261001` object of its `multiagent` argument. `subagents.enabled.predefined_agents` holds the agents it can delegate to, and `workflows.enabled.predefined_agents` holds the agents a workflow can use. In either list, an entry that names an agent looks like `{ agent = { id = ..., version = ... } }`. To let the agent hand work to copies of itself, add `{ self = {} }`:

```hcl
multiagent = {
  multiagent_20261001 = {
    subagents = {
      enabled = {
        predefined_agents = [
          { agent = { id = anthropic_beta_agent.researcher.id, version = anthropic_beta_agent.researcher.version } },
          { self = {} },
        ]
      }
    }
  }
}
```